Lucía owns the GitHub organization of a nonprofit's volunteer developers and is also an Owner of its Claude organization. She wants Claude reviewing two of their repositories, and a new browser tab has just opened on GitHub's install page.

She is installing the Claude GitHub App, which gives Code Review access to repositories. On that page she does three things:

1. Picks the GitHub organization that owns the repositories.
2. Chooses which repositories the app can access.
3. Approves the requested permissions, a set broader than a review uses because other Claude features share it.

When the install completes, the tab returns to Claude. If it shows a **Finish connecting GitHub** button, clicking it links the installation to her Claude organization. Lucía then goes back to the admin page's tab, where the list in the **Add a repository** dialog refreshes.